**Using Git for Windows' SSH client**

Firmware developers at a sensor maker already use the SSH program that comes with Git for Windows, and their administrator wants Claude Desktop's SSH sessions to use the same one.

The managed key is `sshClientPath`, which was in beta when Claude Desktop v3.6556.1 (2026-10-22) widened it. On Windows, that release let it accept Git for Windows' `ssh.exe`, or another OpenSSH 8.5 or newer, under Program Files.

Two conditions apply. Device management, or the bootstrap server that device management names, must set the key. It must also set `sshTransport` to `system-openssh`. The administrator therefore puts both settings in the managed profile: `sshClientPath` with the path to `ssh.exe` under Program Files, and `sshTransport` with the value `system-openssh`.